`thinking={"type": "enabled", "budget_tokens": 10000}` is the argument that turns on extended thinking, a deprecated mode, in an Anthropic Python SDK call. Below, it is paired with `max_tokens=16000` on Claude Haiku 4.5. The loop matches on `block.type`, reading `block.thinking` for thinking blocks and `block.text` for the answer. Claude 4.7 and later models return a 400 error for this setting.

```python
import anthropic

client = anthropic.Anthropic()

response = client.messages.create(
    model="claude-haiku-4-5",
    max_tokens=16000,
    thinking={"type": "enabled", "budget_tokens": 10000},
    messages=[{"role": "user", "content": "Is 1,001 a prime number?"}],
)

for block in response.content:
    match block.type:
        case "thinking":
            print(f"Thinking: {block.thinking}\n")
        case "text":
            print(f"Answer: {block.text}")
```